During code review, Marco notices that a teammate's script removes a vault through the Claude API and then records the result by reading a field called `id`. The response also contains `vault_id`, and both appear to hold the same string. He wonders which of the two the script should depend on.

The script calls Delete a Vault (`DELETE /v1/vaults/{vault_id}`, a beta endpoint), which answers with a confirmation object named `BetaManagedAgentsDeletedVault`. In that object `id` is deprecated, and `vault_id` is the field to use in its place. The two never differ: `id` always has the same value as `vault_id`, the deleted vault's unique `vlt_...` ID.

```json
{
  "id": "vlt_011CZkZDLs7fYzm1hXNPeRjv",
  "type": "vault_deleted",
  "vault_id": "vlt_011CZkZDLs7fYzm1hXNPeRjv"
}
```

Marco asks for a one-word change from `id` to `vault_id`. Since the values match, the records the script writes stay the same.